**Five customers want EFS: how many times does the platform onboard?**

Five times. A platform on Amazon Bedrock with five end customers adopting Enterprise Frontier Safeguards (EFS) runs the onboarding steps separately for each one, and settles each customer's S3 bucket and KMS key first. Suppose one of the five already has a user profile, a second buys API access from the platform, and a third serves Claude to its own customers. Those three fall under Anthropic's guidance on other kinds of end customer, which comes ahead of the standard onboarding steps. The remaining two go straight to the standard steps.